Lucia administers Claude API workspaces for a consultancy. Two projects ended last month and she archived both workspaces. One had been on the list of workspaces reporting to the team's trace collector, and the other never was. She now has to resend that list to add a new project and wonders what to do with the archived pair.

The list is `workspace_ids` on a telemetry destination, the Claude API's registration of an OpenTelemetry endpoint, and an update replaces it whole. The two archived workspaces are treated differently. An update can keep an archived workspace that is already on the list, so the first one's `wrkspc_...` ID may stay in what she sends. An archived workspace can't be added to a list, so the second one has to be left out. This applies to lists of type `include` and of type `exclude`.